An on-call assistant written in Go lets Claude query a metrics database. When a query times out, the engineer wants Claude to read "metrics store timed out, try a shorter range" in place of the raw driver error, and goes looking for a callback that fires before the failure is sent.

The assistant uses the tool runner in the Claude API's Go SDK, a beta helper that runs tools and manages the request/response cycle. It does not currently support intercepting tool errors before they go to Claude. An error returned from a handler, the function that implements the tool, is converted internally into a tool result with `is_error: true`.

The wording is controlled inside the handler. Catch the error there and return a result containing the chosen text instead of returning the error.